Priyanka runs the firewall for a logistics company, and her logs show some laptops trying to reach `browser-intake-us5-datadoghq.com` while other laptops never do. She wants to know what the traffic is and whether she must allow it.

The traffic is Claude Code's operational error reporting. The Claude Code CLI sends these reports only when two conditions hold together: it uses the Anthropic API directly, and a server-side rollout gate enables the reports. A laptop that fails either condition sends nothing to that host.

The host is optional, so Priyanka can leave it off her allowlist. To stop the reports on the laptops themselves, she uses either of two environment variables, `DISABLE_ERROR_REPORTING` or `DISABLE_TELEMETRY`. The variable has to be set before Claude Code launches, because variables exported in the shell are read once at startup.